**Q: Am I remembering correctly that the Canva Code testimonial picked writing as the best thing about Claude Fable 5.1?**

Yes. In the customer testimonial on Anthropic's Claude Platform page that discusses Canva Code, the speaker said: "The standout in Claude Fable 5.1 is the writing: more understandable, more meaningful, and it follows our writing guidance better." The speaker also compared Fable 5.1 with Fable 5 in blind tests and reported preferring Fable 5.1's writing and output. That preference is stated in the first person ("I preferred its writing and output"), so it reflects the speaker's own judgment in those tests.